From her phone on a train, Beatriz starts a cloud session on a repository whose setup script sometimes exits with an error. She also has a nightly scheduled task and wants it to use the plugins she enabled on claude.ai.

Claude Code version 2.1.314 addressed both. Cloud sessions from the web, desktop and mobile apps now start even when a setup script exits with an error, instead of failing to start. Beatriz's session therefore starts despite the script's error, which also means that a started session is no proof that the script succeeded.

For scheduled tasks, runs in Anthropic's cloud now load the plugins enabled on the user's claude.ai account. If her nightly task runs in Anthropic's cloud, the plugins enabled on her claude.ai account are loaded for each run.